# Troubleshooting: a workspace left EFS when only transcripts were meant to stop

**Applies to:** Enterprise Frontier Safeguards (EFS, in beta) with a customer-owned Amazon S3 bucket, managed in the Claude Console.

**Symptom.** An administrator wanted Transcripts and Safety Cases to stop arriving in the bucket. After a save on the workspace's Data retention page, the workspace is no longer on EFS and Anthropic Human Review is on.

**Cause.** The administrator selected the **Anthropic managed** card. Choosing any card other than **Enterprise Frontier Safeguards** and saving is the way to take the bucket off a workspace completely. A workspace that stops sending Sealed Safety Data to your bucket leaves EFS, and the **Anthropic managed** card turns Anthropic Human Review back on by default.

**The setting that was needed.** Transcripts and Safety Cases have a control of their own. Under **Safety Case and Transcript storage**, select **Not copied to your storage** and leave the card alone.

**What to avoid afterward.** A bucket that still receives Sealed Safety Data is in use, so none of the later retirement steps apply to it. Don't delete its storage destination, and don't remove Anthropic's access to it.

**If leaving EFS was the real goal.** Then the card change was the correct first move, and the order is:

1. Take the bucket off each workspace that uses it.
2. Keep the bucket, along with Anthropic's access, while it shows as **Draining** under **Storage destinations**.
3. Remove Anthropic's access last.

Before a workspace's bucket is changed or removed, respond to its open Safety Cases and wait until they close. Otherwise, Anthropic might not read your response file.